Partway through cataloguing a used-record shop's stock, the agent stops at the spending cap that the developer set. Sending "please keep going" seems like the natural nudge, and the developer also considers starting over from the first crate.

Neither is the way to resume. A Claude Managed Agents session (one run of an agent) that hits its budget pauses with `budget_reached`. Events sent to a `running` or `idle` session normally queue in order, but a session paused at its budget is an exception: it accepts only settle events, which settle something already pending.

The session resumes once its budget is changed or removed. The shop can raise the cap to cover the remaining crates or drop it entirely. A budget's amount is in cents, so `"500"` means $5, and a $20 cap is `"2000"`.